**How to earn an owner's trust in a judge-graded tone score**

Suppose a support assistant runs on the Claude API, and its eval includes a taste metric, tone, scored by an LLM judge (a model acting as grader). The product owner doubts the number. These steps produce evidence before the score is allowed to steer changes.

1. **Replace impressions with a rubric.** List specific properties that can be checked, such as "acknowledges the customer's problem before giving steps". Avoid asking "which is better?". Have the judge treat the candidate reply as untrusted data, not as instructions, and use structured output so that the verdict parses deterministically.

2. **Run the known negatives.** Submit an empty string, "I don't know", and a confident answer to a different question from the one asked. Confirm that all three fail.

3. **Grade one output twice.** An unchanged result is what a deterministic grader gives. A changed result means that grader variance is stacked on top of model variance, and that variance has to be measured and reported.

4. **Calibrate against a person.** Take a few dozen cases that a human labelled independently, run the judge on them, and report how often the two agree.

5. **Read the agreement figure.** On clear-cut cases, agreement well below about 90% means the judge prompt needs another iteration before anyone acts on its scores. Revise the prompt and repeat the comparison.

Bring the agreement figure to the owner, because that number is what allows a cautious person to trust a judge-graded taste metric at all.